A system prompt passage headed "Finishing work" is the recommended remedy when a Claude Fable 5.2 agent ends turns with tasks incomplete. It asks the model to persist while it still owes requested work and to continue with anything that doesn't hinge on the user's answer. For errors, timeouts, locked files, empty results or failing tools, it tells the model to diagnose first and then wait and retry, fix the request, or switch to another tool or source. It should end with this safeguard:

```text
This does not override the need for confirmation on risky or destructive actions.
```